A 10-point pass-rate gain from a new Claude API prompt sits inside the noise of an eval with 25 cases run twice each, where uncertainty is around ±14 points. The same gain exceeds the noise once the set holds 100 cases, still run twice, because uncertainty shrinks to about ±7 points. These figures are the eval's noise floor (the half-width of the paired-difference 95% confidence interval), estimated for pass-rates with `1/sqrt(n·R)`, where n counts cases and R counts reps.